**Q: I use an Admin API key for organization tasks on the Claude API, so I expected it could configure every `inference_data_privacy` option on a Workspace. Can it?**

An Admin API key can do very little with that parameter. To set `inference_data_privacy`, which governs a Workspace's retained inference data, transcript copies and human review, use an OAuth token or an API key that belongs to a user or a service account.

The single exception is that an Admin API key can set `safeguards_storage` to `none`. Even that works only if the organization is on zero data retention and the change doesn't detach storage. The parameter is part of the beta Create Workspace endpoint (`POST /v1/organizations/workspaces`) and also requires `efs-2026-10-01` in the `anthropic-beta` header.